A developer building an internal dashboard for a university wants the second batch of roles from its Claude Enterprise organization. Her first instinct is to send a page number such as 2.

The Claude API's List RBAC Roles endpoint (`GET /v1/organizations/rbac_roles`, Claude Enterprise organizations only) pages with a cursor. Each response carries `next_page`, an opaque cursor that is either a string or null, and `has_more`, a boolean that indicates whether more results exist beyond the current page. To continue, she copies the `next_page` token from the previous response unchanged into the optional `page` query parameter:

```bash
curl "https://api.anthropic.com/v1/organizations/rbac_roles?page=eyJjdXJzb3IiOiAicmJhY19yb2xlXzAxIn0" \
    -H 'anthropic-version: 2026-10-21' \
    -H "Authorization: Bearer $ANTHROPIC_API_KEY"
```

Her loop repeats this request with each new token for as long as `has_more` is `true`.